**Comparing the task list, task and phase tools in the Zoho Projects plugin for Claude**

Three of the tool groups in the Zoho Projects plugin for Claude follow nearly the same pattern. Task lists, tasks and phases each have three retrieval tools whose names start with "get", at least one create tool and exactly one update tool. These are MCP (Model Context Protocol) tools, meaning named operations that Claude calls to work with Zoho Projects.

| Role in the name | Task lists (6) | Tasks (5) | Phases (5) |
|---|---|---|---|
| Get by portal, or with no scope named | `getTaskListsByPortal` | `getTasksByPortal` | `getPhases` |
| Get by project | `getAllProjectTaskLists` | `getTasksByProject` | `getProjectPhases` |
| Get details | `getTaskListDetails` | `getTaskDetails` | `getPhaseDetail` |
| Create | `createTaskList`, `createDefaultTasklist` | `createTask` | `createPhase` |
| Update | `updateTaskList` | `updateTask` | `updatePhase` |

Task lists have six tools where tasks and phases have five, and the difference is the second create tool, `createDefaultTasklist`.

The names are less regular than the pattern suggests. Task lists and tasks both have a tool ending in "ByPortal", while the phase group has plain `getPhases`. Each project-level getter is worded differently: `getAllProjectTaskLists` for task lists, `getTasksByProject` for tasks and `getProjectPhases` for phases. The phase tool `getPhaseDetail` is singular, whereas `getTaskListDetails` and `getTaskDetails` end in "Details".